**Speeding up frame conversion in a WPF app built on the Zoom Video SDK**

A WPF app on the Zoom Video SDK for Windows has an extra step when showing video: turning a `Bitmap` into a `BitmapSource`. The WPF sample did this by encoding the frame as PNG through a `MemoryStream`, which a production quality review flagged as a medium-severity issue. That review is part of the UI Integration Guide in the partner-built Zoom plugin (anthropics/knowledge-work-plugins). For speed, its recommended replacement is `System.Windows.Interop.Imaging.CreateBitmapSourceFromHBitmap`.